**I'd love to animate Claude's to-do list as items get ticked off. Do I need to remember the previous list myself to see what changed?**

You don't. In the TypeScript Agent SDK, the `TodoWrite` tool returns a `TodoWriteOutput` holding both versions: `oldTodos` is the list before the write and `newTodos` is the list after it. Every item has `content`, `activeForm` and a `status` of `"pending"`, `"in_progress"` or `"completed"`.

```typescript
// output is a TodoWriteOutput
const done = output.newTodos.filter((t) => t.status === "completed");
```

Claude Code provides `TodoWrite` in place of the Task tools when `CLAUDE_CODE_ENABLE_TASKS=0` is set. From Claude Code v2.1.268 (SDK v0.3.268), these tools are on by default only for Claude Opus 4.7, Claude Sonnet 4.6, Claude Haiku 4.5 and earlier; other models need an opt-in.